To control the format in which Claude replies on the Claude API, set `output_config.format`; that feature is called JSON outputs. To keep the inputs of a tool call within the tool's schema, add `strict: true` to the tool definition; that feature is called strict tool use. Together these two settings make up what the Claude API calls structured outputs.